**Team style guide: consuming the tool runner in TypeScript, C# and Go**

Our services call Claude with the tool runner, the beta SDK helper that executes requested tools and manages conversation state. These rules keep the three codebases consistent.

**Rule 1: choose the consumption mode on purpose.** Iterate over the runner when the feature displays or inspects Claude's intermediate messages. Otherwise run it to the end and take the final message directly.

**Rule 2 (TypeScript): await the runner itself.** No extra method is needed.

```typescript
const client = new Anthropic();
const runner = client.beta.messages.toolRunner({
  model: "claude-opus-5-6",
  max_tokens: 1024,
  tools: [getWeatherTool, calculateSumTool],
  messages: [{ role: "user", content: "What's the weather like in Seoul?" }]
});

const finalMessage = await runner;
```

Print the answer by looping over `finalMessage.content` and logging `block.text` for blocks where `block.type === "text"`.

**Rule 3 (C#): parameters first, tools second.** Pass `client.Beta.Messages.ToolRunner` a `new MessageCreateParams` that sets `Model = Model.ClaudeOpus5_6`, `MaxTokens = 1024` and a `Messages` list containing a `BetaUserMessageParam` with its `Content`. The second argument is `[getWeatherTool, calculateSumTool]`. Then write `var finalMessage = await runner.RunUntilDoneAsync();` and print `textBlock.Text` for each block of `finalMessage.Content` on which `block.TryPickText(out var textBlock)` succeeds.

**Rule 4 (Go): tools first, nested parameters second.** `client.Beta.Messages.NewToolRunner` reverses the C# order and begins with a `[]anthropic.BetaTool` slice. An `anthropic.BetaToolRunnerParams` value follows. Put `Model: anthropic.ModelClaudeOpus5_6`, `MaxTokens: 1024` and `Messages` inside its `BetaMessageNewParams` field.

**Rule 5 (Go): check the error.** `runner.RunToCompletion(ctx)` returns two values, the final message and an error. Test `err != nil` before reading `finalMessage.Content`.